Typing "keep it short" or "explain each change" into prompt after prompt is a sign that the request belongs at the session level. The same goes for repeatedly telling Claude to get started without routine questions. Claude Code handles these standing preferences with output styles, instruction sets that apply to every response in the session. Selecting a built-in style once replaces restating the preference with each new message.